**Troubleshooting: Go build and setup problems with Claude Managed Agents**

These entries apply to the Anthropic Go SDK, where Managed Agents calls are found under `client.Beta`.

**The SDK imports do not resolve.** Compare your paths with the correct ones. The install command is `go get github.com/anthropics/anthropic-sdk-go/v2`, and both imports include `/v2`:

```go
import (
    "github.com/anthropics/anthropic-sdk-go/v2"
    "github.com/anthropics/anthropic-sdk-go/v2/option"
)
```

The first path provides package `anthropic`, and the second provides client options.

**The field `OfBetaManagedAgentsAgent` is not recognized.** This typed variant of `BetaSessionNewParamsAgentUnion` starts a session on a specific agent version, and its name depends on the SDK release. In Go SDK 2.16.0 and earlier, the field is `OfBetaManagedAgentsAgents`. Use that spelling on those releases and the singular spelling on later ones. If no particular version is required, reference the agent by ID string, where `agent` is the result of `client.Beta.Agents.New`:

```go
Agent: anthropic.BetaSessionNewParamsAgentUnion{OfString: anthropic.String(agent.ID)}
```

**The program must use one specific API key.** Supply it as a client option:

```go
client := anthropic.NewClient(
    option.WithAPIKey("your-api-key"),
)
```

Reserve this form for that situation. Otherwise call `anthropic.NewClient()` and let it read credentials from the environment.

**It is unclear where the model goes when starting a session.** `Model`, `System` and `Tools` belong to the agent object. A session needs an agent that already exists, so create the agent first and point the session at it.